The status **Linked** on a cloud account's page in Anthropic's Verification Portal means that the link succeeded. You see the page after you click **Verify**, follow any further prompts, and click **Done**. A different status, or an error, calls for a fix. The Linked cloud accounts troubleshooting page, at https://platform.claude.com/docs/en/manage-claude/linked-cloud-accounts/troubleshooting, matches what you see in the portal to the fix for it.